Clicking **Continue** once more is the remedy when the first submission of the Claude Platform on AWS sign-up form fails over federation in the AWS Console. Sign-up involves an IAM enablement that may not be in effect the instant it is requested, so an initial attempt can fail where a repeat goes through. The message that identifies this case reads "Sign-up failed: Failed to enable OutboundWebIdentityFederation".